Two co-founders of a recipe startup are chatting over lunch about the assistant they plan to build on Claude. One of them asks, out of curiosity, whether the prompts and answers passing through their product would end up teaching future versions of the model.

The Claude Platform page answers under the heading "Your data stays yours." It states that, by default, Anthropic does not use customer data from commercial deployments to train Claude. The founder repeating this to her partner should keep both qualifiers. "By default" describes the standard setting, and "commercial deployments" describes which customer data the statement covers. Their assistant, built on the Claude Platform as a business product, is the kind of commercial deployment the statement refers to, and the claim is Anthropic's.